An idea, a conversation in Slack, a meeting recording in Zoom, a Databricks report, and information from Google Docs are the kinds of unstructured data that a person uses to make sense of the day, according to Asana Chief Product Officer Arnab Bose. He said of such a person: "They talk it through with Claude, and then they can pump all of that into the structure that Asana provides with projects and tasks." Asana employees have Claude as their default AI tool, with connections to work platforms that include Google Drive, Slack, and Asana.